A plugin skill's name and description are always loaded by Claude Code, while the body of SKILL.md comes in when the skill triggers and its references and examples come in when they are needed. Claude Code locates these skills automatically by looking through the plugin's `skills/` directory for subdirectories with a `SKILL.md` file. The skill-development skill in Anthropic's plugin-dev plugin calls this behavior auto-discovery.